**Question:** Importing our app into the eval drags in a pile of setup, so I'd rather copy the prompt over and hit the Claude API directly from the test script. Same model, same prompt. Equivalent?

**Answer:** Don't assume so. The eval runner must call the application's real entry point, the same function that production traffic goes through. A re-implemented call measures a different setup from the one you ship, and it does so silently: the run completes and produces scores that describe your copy rather than your app. Prompt and model are only part of the configuration, since tool definitions, sampling parameters and scaffolding count too. Accept the setup work and have the runner invoke the app itself.